A developer wiring her own approval buttons wants to know what to send when a user rejects a command and how to handle two quick clicks. In the assistant-ui quickstart for Claude Managed Agents (Anthropic's claude-quickstarts repository), an Allow or Deny click becomes a `user.tool_confirmation` event:

```json
{ "type": "user.tool_confirmation", "tool_use_id": "sevt_...", "result": "deny",
  "deny_message": "Not on this box." }
```

The `tool_use_id` is the event id of the tool-use. According to the README, a denial reaches the analyst agent (labelled `opus` there) as the tool's result, so it adjusts instead of retrying. Confirmations are batched into one send: two clicks in the same beat ride together, because racing sends can be rejected mid-resume.